The Compliance API on the Claude Platform provides an activity feed, which is a log of security-relevant events across an organization. Admins can fetch activity logs from it and narrow the results with filters. Anthropic's March 30, 2026 announcement names three of them: time range, specific users, and API keys. Events in the feed include actions like creating an API key or downloading a file.